Before wiring up a "test my setup" button for a webinar site, a contractor needs to decide which check comes first and what the function should hand back when everything runs.

The Diagnostic Page Pattern example, in the probe-sdk skill of the Zoom plugin in Anthropic's knowledge-work-plugins repository, lays out an order. Its async function `runDeviceChecks(videoCanvas)` uses the Zoom Probe SDK to request media permission, enumerate devices, pick camera, microphone and speaker IDs, diagnose audio, and then diagnose video. The IDs come from the device list, and the two diagnoses use those IDs. If the permission and device steps succeed, the function ends with:

```javascript
return { ok: true, devices: devices.devices, audioResult, videoResult };
```

The contractor's page therefore receives the device list along with separate audio and video results in one object.